"What is actually different in the new one?" A product lead at a language-tutoring startup asked this before approving any engineering time. The tutor currently runs on Claude Opus 5.5 through the Claude API, and a developer had started sending the same lesson prompts to both models and noting differences in a spreadsheet.

The developer can begin with Anthropic's page "What's new in Claude Opus 5.6", at https://platform.claude.com/docs/en/models/opus-5-6/whats-new-opus-5-6. That page describes Claude Opus 5.6 through its changes from Claude Opus 5.5, which is the exact comparison this team needs.

The baseline matters when reading it. The comparison point is Claude Opus 5.5, so a team coming from an older model should keep in mind that the listed changes are measured from Claude Opus 5.5 and not from the model they run.